**Claude Code as the toolkit for plugin builders**

Claude Code is Anthropic's command-line coding tool, and most of the tooling for building and checking a Claude plugin lives in it. It validates the plugin folder, runs evals, and loads a plugin from a local folder so that the developer can try it before pushing. People who only want to use plugins do not need Claude Code.